# Worked example: a Claude Enterprise MCP tunnel behind a forward proxy

An engineer is deploying a Claude Enterprise MCP tunnel with Docker Compose, and the network has a forward proxy at `proxy.example.corp:3128`. This forward proxy is distinct from `mcp-proxy`, the stack's own proxy for MCP servers. Networks without a forward proxy skip all of this.

**The address.** She writes it as `http://proxy.example.corp:3128`, since it has to begin with `http://`, and passes it in `HTTPS_PROXY`. She leaves `HTTP_PROXY` unset. `NO_PROXY` is not needed, as only connections to Anthropic go through the forward proxy. This forward proxy requires credentials, so she asks for the preferred arrangement: a rule that lets the stack through without them.

**The services.** Two services need the variable. `tunnel-client` has an `environment` key already:

```yaml
    environment:
      TUNNEL_ID: ${TUNNEL_ID:?}
      HTTPS_PROXY: http://proxy.example.corp:3128
```

The `setup` service has no such key, so she adds one:

```yaml
  setup:
    <<: *hardening
    image: ${PROXY_IMAGE:?}
    entrypoint: ["/setup"]
    command:
      - init
      - --api-url=https://api.anthropic.com
      - --output=dir:/data
      - --transport=relay
      - --tunnel-id=${TUNNEL_ID:?}
      - --tunnel-domain=${TUNNEL_DOMAIN:?}
      - --skip-token
      - --register-ca
    environment:
      HTTPS_PROXY: http://proxy.example.corp:3128
    volumes:
      - ./data:/data
    profiles: ["setup"]
```

The `*hardening` alias refers to the security settings that all three of the stack's services share. Had she deleted `setup` in order to use her own server certificate, only `tunnel-client` would need the edit.

**The images.** Her team also built its own versions of both images for the forward proxy. In `.env` she points `PROXY_IMAGE` at their `tunnel-gateway` build and `TUNNEL_CLIENT_IMAGE` at their `tunnel-client` build, each in the form `<repository>@<digest>`. She then signs in to the team's registry, a step that every host in the deployment needs.